CONTRIBUTING.md in Anthropic's GitHub repository anthropics/claude-for-financial-advisors opens with a warning that the repository is not actively maintained or monitored. The Claude for Financial Advisors plugin is published there as a reference implementation, and pull requests and issues may not receive a response. The guidance in the file is written for anyone forking or adapting the plugin, and it also applies to any pull request that does get reviewed.